**One-line and detailed prompts for Anthropic's document skills**

Anthropic's document skills, such as `xlsx` for Excel and `pptx` for PowerPoint, work from very short prompts because the skill takes care of the complexity. The Claude Cookbook tutorial "Introduction to Claude Skills" (October 14, 2025), which uses the beta Messages API in Python with `claude-sonnet-4-6` as its default model, gives these one-liners:

```python
prompt = "Create a quarterly sales report Excel file with revenue data and a chart"
prompt = "Create an executive summary presentation with 3 slides about Q3 results"
```

For more control over the output, write a detailed prompt that lists specific requirements such as categories, formulas and formatting.